**Q: I heard Claude can hook into a big collection of science tools. What is that, and does it run in the browser?**

You are probably thinking of the ToolUniverse integration, also called the ToolUniverse MCP. It gives Claude access to a library of more than 600 vetted scientific tools for exploring hypotheses, comparing competing ones and iterating on analyses. It is offered as a desktop extension in the Claude Desktop App, so the Desktop App is where you install it. The integration depends on Claude's ability to use local connectors through a desktop extension. Claude Code users have a separate route, which is the ToolUniverse guide for Claude Code.